**Q: Something's been bugging me. If the MCP server is what tells my client which authorization server to use, couldn't my service's credentials end up at the wrong one?**

Pin the issuer to prevent that. The client credentials providers in the official MCP SDKs accept the issuer of the authorization server that provisioned your credentials, and with it set, the client refuses to send them to any other authorization server the MCP server might advertise. The option is `expectedIssuer` in the TypeScript providers and `issuer` in the Python providers. In TypeScript:

```typescript
const provider = new ClientCredentialsProvider({
  clientId: "my-service",
  clientSecret: "s3cr3t",
  expectedIssuer: "https://auth.example.com",
});
```

In Python, pass `issuer="https://auth.example.com"` to `ClientCredentialsOAuthProvider` or `PrivateKeyJWTOAuthProvider`. Pinning is available for both client secrets and JWT private keys.